**When a mod hook ignores other mods' interface in Claude Code**

A mod's hook may never fire for a control that another mod provides, or may miss another mod's pane or its row above the prompt. On Claude Code v2.1.323 and later, that is the expected behavior for a hook that names no target mod. It applies to controls for the `ui.press`, `ui.input`, `ui.select`, and `ui.focus` events, and to panes and rows for `ui.render`. Earlier versions ran such a hook for all mods. The missing piece is the `plugin` field in the hook's matcher (its filter object).

```javascript
on('ui.render', { plugin: 'other-mod' }, async ($, e, next) => {
  return next(e)
})
```